**Require trusted devices** is an account setting that affects how a local Claude Code session gets into a project (Projects, public beta). If a session on your own machine shows no **Move to project** option and this setting is on for your account, bring the work over manually. The same applies if you don't use Remote Control. Open or create a project, then describe the work in the project conversation, or push the session's branch, add its repository, and tell Claude the branch name.